Merge conflicts are a risk for anyone who patches command code by hand in the anthropics/anthropic-cli repository. They can arise between a manual patch and changes from the code generator, because most of that command code is generated from the API spec. A hand edit is not lost when the code is generated again, since modifications persist between generations. The contributing guide for `ant`, the Claude Platform CLI, states both the persistence and the possible conflicts.